Kwame, controller at a payments startup, uses one address on Ethereum, Arbitrum and Binance's chain. He is concerned that a balance check might add a token up across all three networks before comparing it.

The tres-asset-balance-validation skill in the TRES Finance plugin for Claude Code requires matching of regular assets to be chain-aware. The skill compares TRES Finance balances with DeBank, and both sides carry chain information. DeBank's `all_token_list` endpoint returns a `chain` field per token, with values such as `"eth"`, `"arb"` and `"bsc"`. TRES balances are tied to a specific platform through the wallet's `platforms` array or the balance's context.

The rule is always to prefer a per-chain match before falling back to cross-chain aggregation. Kwame's Arbitrum balance is therefore compared first with DeBank's `"arb"` entry, and aggregation across chains is only the fallback.